**Q: How does Zero Trust for AI agents fit with the rules in regulated industries?**

Anthropic's Zero Trust for AI agents guide says that healthcare, finance, government and other regulated sectors face specific requirements, and that agentic AI deployments must also address them. In the guide's view, Zero Trust aligns with and enhances existing regulations. The guide adds a forecast: the governing bodies that oversee these compliance regulations will likely adopt Zero Trust and integrate it into existing requirements. That last point is Anthropic's expectation about future adoption and is stated as likely, not as settled.